**First running result versus progress update when the outcome arrives**

Claude API async tools distinguish a call's first running result (the immediate `status: "running"` answer) from a progress update (a later result for a call still in progress). The difference shows when a final result arrives after a response was left out of `messages`. A first running result in the last `user` message gives way to the final result alone, with identifiers such as the job ID retained:

```json
{ "type": "tool_result", "tool_use_id": "toolu_01", "content": "Job 12: 227 passed, 1 failed: test_login" }
```

A progress update is instead replaced by one block holding both outputs and the new result's `status`.